**Can I query the Models API to find out whether thinking survives compaction for a given Claude model? I spotted `capabilities.compaction`.**

That field answers a narrower question. Read with the `compact-2026-09-04` beta header, the Models API's `capabilities.compaction` tells you about on-demand compaction itself. It does not tell you whether the append-only form is available, which is the form where `thinking` blocks in the turns kept after the summary stay valid under preserved thinking. Don't use the capability as your switch for relying on those blocks. For that form, look up your model and platform in the Availability section of `https://platform.claude.com/docs/en/build-with-claude/compaction-thinking-blocks`, and assume it is missing when the pair isn't listed.